**Does Claude Platform 101 skip MCP and Skills?**

*A coworker told me Claude Platform 101 on Claude Academy stops at basic tool use, so I'd have to look elsewhere for MCP and Skills. True?*

Your coworker is mistaken. Claude Platform 101 has a lesson named "MCP" and another named "Skills", both in the part titled "Extending your agent". That part contains four lessons, listed in this order: "Built-in tools", "Skills", "MCP" and "Context management". The lesson your coworker probably remembers, "What is tool use?", belongs to the preceding part, "Teaching your agent". The course continues past it into "Extending your agent", and then on to "Managed Agents" and "Building with Claude Code".